Anyone who finds a problem in the Claude for Financial Advisors plugin has two routes, depending on the kind of problem. Opening a GitHub issue is allowed, though a reply may never come because the repository is not actively monitored. A security concern takes the other route: rather than filing an issue, the reporter follows the repository's SECURITY.md.